The Limited Use requirements form part of the Chrome Web Store User Data Policy. Anthropic says that this policy, with those requirements included, will be followed in how information received from Google APIs is used. The commitment is made for Claude in Chrome, Anthropic's extension that reads signed-in pages and clicks, types and fills forms.